**Nightly job needs to list every stored file. Which identity?**

*Writing a cleanup script against self-hosted Claude Managed Agents. It has to see all uploads and session files, regardless of owner.*

Run it with the server API key or as an administrator. On a self-hosted server, Files API access depends on the caller's role, and those two reach every file. A person with the `developer` or `user` role sees a narrower set: their own uploads, plus the files of sessions that they can read. A script that runs as one of them could miss files.

The Files API is in preview on self-hosted servers. A request that lists or reads files needs the `self-hosted-files-2026-12-09` beta, or the server returns a `400` error. Even with full reach, clients can't download an upload.